**Checklist, please: what does a Linux box need so Claude Cowork can run commands locally?**

For Claude Cowork or Unified Claude in Claude Desktop on Linux (beta), local commands depend on three pieces:

1. Hardware virtualization (KVM), which is sometimes switched off in firmware and can be enabled in BIOS or UEFI settings.
2. Permission to use it, which comes from membership in the KVM group: run `sudo usermod -aG kvm $USER`, then log out and back in.
3. QEMU and its supporting packages, which `apt install` pulls in automatically. A direct .deb install needs them added by hand.

With unified Claude, tasks run in the cloud, so these three matter only for commands on your computer. You also need about 25 GB of free disk, at least 8 GB of RAM and a paid plan.